"Your invitation is valid until ___." A chat bot that greets new hires at an e-bike rental company leaves that blank, and it also keeps reminding people who joined the Claude Console organization weeks ago.

Fields on the Admin API's invite object solve both problems. The Python call that creates an invite returns `id`, `email`, `status` and `expires_at`, and `expires_at` fills the blank:

```python
client = anthropic.Anthropic()

invite = client.organization.invites.create(email="user@example.com", role="developer")
print(invite.id, invite.email, invite.status, invite.expires_at)
```

The stray reminders arise because `client.organization.invites.list` returns pending, accepted, and expired invites together. Appearing in that list doesn't mean someone has yet to join, so the bot must check each invite's `status` before sending anything. By default, a Claude Console organization accepts only an `org:admin` access token for inviting a member, read from `ANTHROPIC_AUTH_TOKEN` with `ANTHROPIC_API_KEY` unset.